**Q: I thought Draup for Sales only worked one company at a time. I'm planning for a whole sector, so it's no use to me, right?**

That is mistaken. Draup's listing in the Claude marketplace says that users of Draup for Sales can ask about an account or an industry. The plugin offers industry views of a vertical, which is a single industry segment. Those views cover the vertical's top priorities, its IT spend, its outsourcing vendors and its top employers, as well as the fast-growing or shrinking companies within it. The answers are grounded in Draup's proprietary data, and prioritizing a territory is among the typical uses that the listing names.